**A one-line check from the terminal**

Ben, a solo developer running a tutoring app, has an Anthropic API key in his shell and wants a single command that confirms traces can reach his backend. He is unsure what to put in the request body.

Nothing goes in the body. The Claude API tests a telemetry destination with an empty POST to `api.anthropic.com`, authenticated with the API key as a bearer token:

```bash
curl https://api.anthropic.com/v1/organizations/telemetry_destinations/$DESTINATION_ID/test \
    -X POST \
    -H 'Content-Length: 0' \
    -H 'anthropic-version: 2026-10-21' \
    -H "Authorization: Bearer $ANTHROPIC_API_KEY"
```

Ben sets `DESTINATION_ID` to the destination's ID, which starts with `tdst_`. The `Content-Length: 0` header marks the empty body. The API sends one span named `anthropic.test` and answers 200 whether or not delivery worked, so Ben reads `result.type` for `success` or `failure`.